**Q: If we don't supply our firm's PowerPoint template, pptx-author falls back to default layouts, correct?**

Correct. The pptx-author skill in Anthropic's financial-services repository, which writes .pptx files in headless managed-agent sessions, tells Claude to use the firm template when one is mounted at `./templates/` and to use default layouts otherwise. Its `python-pptx` example shows both cases:

```python
prs = Presentation("./templates/firm-template.pptx")  # if a template is provided
# or: prs = Presentation()
```

To have the deck built on the firm's template, mount it at `./templates/`. With nothing mounted there, the deck still gets built, on the default layouts.